**Some items in my Message Batches results ended with `invalid_request_error`. The only thing they share is `"thread": {"type": "create"}`. Coincidence?**

That field is the cause. Message threads are a beta Messages API feature (header `message-threads-2026-08-12`) that keeps a conversation on the server between turns, and Message Batches doesn't support them. Any batch request item that includes `thread` ends with an `invalid_request_error`, and you find that error in the batch results for the item. Remove `thread` from those items and give each one its full conversation, along with `system` and `tools` if it uses them.